A screenwriting assistant holds entire drafts in context, and its tech lead needs numbers to justify reworking how it updates instructions and effort mid-session.

Anthropic measured both approaches on the Messages API with Claude Fable 5.1, Claude Opus 5.5, and Claude Sonnet 5.5. The cached conversation was about 100,000 tokens and held the model's first reply with its thinking.

| Change | Cost | Versus the in-message form |
| --- | --- | --- |
| System prompt edit | up to $1.26 USD | about 25 to 50 times |
| Top-level effort change | up to $1.02 USD | 20 to 40 times |
| Either change in a message | up to $0.026 USD | baseline |

The in-message forms, mid-conversation system messages and per-message effort (beta), are cheaper because they keep the prompt cache. Support for each varies by model.